A developer at a freight brokerage runs a quoting agent that consults a second model on tricky routes. She changes the agent to a newly released Claude model, leaves the rest of the definition alone, and gets a 400 error back.

Her agent runs on Claude Managed Agents (beta, header `managed-agents-2026-04-01`), where that second model is called the agent's advisor. The agent's model and the advisor's model have to form a valid pair once the update is applied, and the API answers an invalid combination with a 400 error. Her existing advisor doesn't pair with the new model.

The fix is a single update that carries both changes: the new `model` value for the agent, and a new model for the advisor that pairs with it. The advisor setting lives in the agent's `multiagent` block.